**Decision guide: which Claude Tag request fits your sales question**

Claude Tag, mentioned as @Claude in a channel, handles several kinds of sales request through a connected CRM. They differ in what you ask for and where you ask.

| Your need | What to request | Where to ask |
|---|---|---|
| The state of one account or deal | Recent activity, open items or where the deal stands | The account's channel |
| A regular view of the pipeline | A scheduled digest | The team's sales channel |
| Deals that have stopped moving | Deals at a stage, with time spent there | The team's sales channel |
| Preparation for a call | A brief | The team's sales channel |

**One account, one question.** Ask in the account's channel each time the question arises, and say which information you want.

**The same overview every week.** Ask for a routine, which is a task Claude Tag runs on a schedule. It can post a pipeline review from the CRM every Monday, for example. Anyone in the channel can later list the routine or disable it by name.

**A suspicion that deals are stuck.** Have Claude Tag query the CRM for the deals at a given stage and how long each has been there.

**A call coming up.** Request a brief. Claude Tag combines the CRM record with what the team has said in the channel and posts the result in a thread, where you can ask follow-up questions.

The last three requests go in a sales channel that has the same CRM connection as the account's channel.